Diffing last month's Security posture results against today's, or one organization's against another's, requires pairing up the same control on each side. In Claude Platform's Compliance API, the readable label is a poor basis for that. If "Directory sync (SCIM)" were reworded, a match on `display_name` would treat one control as two. The value `directory_sync_enabled` stays the same over time and across all organizations, and it is found in the control's `id` field.